A pension trustee opens an agent-built valuation, sees a discount rate, and asks where it came from. The workbook gives no answer, and the developer of the trustee portal wants future models to show their reasoning.

Outcomes in Claude Managed Agents (beta) score an agent's artifact against a markdown rubric, and the rubric can demand that assumptions and methods be stated or justified. Anthropic's example rubric for a discounted cash flow (DCF) model does so:

```markdown
## Discount Rate
- WACC is calculated with stated assumptions for cost of equity and cost of debt
- Beta, risk-free rate, and equity risk premium are sourced or justified

## Terminal Value
- Uses either perpetuity growth or exit multiple method (stated which)
```

The grader scores each criterion independently and reports which passed or failed, and the agent receives that feedback for its next iteration.